# Code review: a Python watcher for Claude Code background sessions

**Submitted code**

```python
import glob, json

for path in glob.glob("/home/dev/.claude/jobs/*/state.json"):
    job = json.load(open(path))
    if job["state"] == "blocked":
        print("finished, send next task:", path)
```

**Comment 1: wrong data source.** Claude Code keeps per-session files under `~/.claude/jobs/<id>/`, but they are not a stable interface. Writing to them fails too: a value that a session or another program puts in `state`, `detail`, `tempo` or `needs` is replaced on the next update. The supported route for an outside tool, whether a scheduler, a status bar or a supervising Claude session, is to poll `claude agents --json --all`, which keeps listing sessions after their process exits.

**Comment 2: wrong state.** A session that completed its last turn and is ready for another prompt reports `done`, whether or not its process is still alive. `blocked` is reserved for a session that can't continue without you, for example after asking a question, hitting a permission or sandbox decision, running into an expired login, or starting with no first prompt.

**Comment 3: fields vary by kind.** Every entry has `cwd`, `kind` and `startedAt` (Unix milliseconds). `id` and `state` belong to background sessions, so filter on `kind` first. The five `state` values are `working`, `blocked`, `done`, `failed` and `stopped`.

**Revised code**

```python
import json, subprocess

out = subprocess.run(["claude", "agents", "--json", "--all"],
                     capture_output=True, text=True, check=True).stdout
for s in json.loads(out):
    if s["kind"] != "background":
        continue
    if s["state"] == "done":
        print("ready for next task:", s["id"], s["cwd"])
    elif s["state"] == "blocked":
        print("needs you:", s["id"], s.get("waitingFor"))
```

The printed `id` works with `claude attach`, `claude logs` and `claude stop`.

**Comment 4: progress notes.** If a session should describe progress in its own words, have it write a separate file, for example under `$CLAUDE_JOB_DIR/tmp`, and leave `state.json` alone.